**Q: I have a script that sends 50 test questions through my Claude app and saves the answers to a file. Am I done?**

You have two of the three parts. An eval for a Claude-powered application consists of a set of input examples, a way to run the app against each input, and a way to grade each output. Your 50 questions are the inputs, and your script is the runner. The missing piece is grading: some method that judges each saved answer. Until that exists, the file holds outputs with no verdict on them. If you use `/claude-api build-eval` to finish the job, the grading method is one of the two things it asks you to approve, the other being the inputs.